**Going back to the original model after a fallback**

*A developer with an assumption to check:* My support bot defaults to `claude-haiku-5-5`. When it refuses, my code resends to `claude-sonnet-5-5`. I figured the swap is one-off and the following user message returns to Haiku. Correct?

*Answer:* The recommended pattern on the Claude API is the opposite: keep the conversation on the model that answered. Once your client-side retry finishes, read `response.model`, store it alongside the conversation, and pass it as `model` on later turns. In Python:

```python
conversation_model = response.model

next_response = client.messages.create(
    model=conversation_model,
    max_tokens=1024,
    messages=messages,
)
```

Here `messages` is your conversation history plus the new user message. If Claude Sonnet 5.5 took over, `conversation_model` holds `claude-sonnet-5-5`, and the rest of that conversation goes there.